# How to move Claude Code hooks to a Windows machine

Command hooks that work elsewhere can fail on Windows without Git Bash. There, a shell-form hook with no `shell` field runs in PowerShell. These steps cover command hooks on `PreToolUse`, `PermissionRequest`, and `PreSkillShellCommand`, whose failures on such a machine can block the action when `onFailure` is unset.

**1. Read the error.** The text `PowerShell started no program` means PowerShell received a `command` consisting only of quoted strings, such as this one, and printed it without running anything:

```json
"command": "\"C:\\Tools\\guard.exe\""
```

**2. Give Bash scripts a Bash.** For a script written for Bash, install Git for Windows. When Git Bash is installed in a place Claude Code doesn't find, set `CLAUDE_CODE_GIT_BASH_PATH`. In both cases, start a new session.

**3. Mark hooks that only print.** Sometimes printing is the intent, as with a hook that emits fixed JSON. Add the field below, and the hook exits 0:

```json
"shell": "powershell"
```

**4. Keep permission denials in JSON.** While rewriting a `PermissionRequest` hook, don't replace its JSON with exit code 2. Claude Code doesn't read exit 2 as a decision on that event. The hook denies through the `decision` object.

**5. Pin PowerShell guards.** A PowerShell hook that must block on failure stops doing so once Claude Code finds Git Bash, if `onFailure` is unset. Set `"onFailure": "block"` (v2.1.295 or later) along with `"shell": "powershell"`.